**I'm writing up how our members can ask for help. Can the API tell me which requests they can't send to admins, and who may reach Anthropic support?**

Yes, both appear as string lists in the Compliance API's effective organization settings, returned by `GET /v1/compliance/organizations/{organization_id}/settings`.

For requests inside your organization, check `disabled_admin_request_types`. It names the kinds of request that members cannot send to their admins, and `enable_connector` is one example of such a kind. Note the direction: this list holds what is disabled.

For contact with Anthropic, check `support_contact_designated_groups`. It lists the groups whose members can contact Anthropic's support team, and it belongs to the admin setting "Message the Anthropic team". The values are group IDs, not the IDs of individual members.